A community organizer planning a one-day gathering for local builders wants to see how another event mixed talks with hands-on time, and which parts attendees had to book. The agenda of Code w/ Claude 2026 Tokyo is one example.

Talks took place on two stages, the Founder stage and the Builder stage. From 10:00 to 10:30 Japan Standard Time, "Building AI-native across industries with NTT, Mizuho and Mercari" was on the Founder stage while "What happens when domain experts can finally build" was on the Builder stage. The agenda also listed a workshop, "Tool, skill, or subagent? Decomposing an agent that outgrew its prompt", with Karan Sampath of Anthropic.

Demos and office hours ran all day under different rules. Attendees could drop by for a demo between sessions, but office hours required signing up in advance.